Ben administers Claude for a retailer where only the web developers use GitLab. He would like Claude to handle GitLab questions in their channels and leave the marketing and finance channels as they are.

In Claude Tag, the first GitLab token added from the **Claude's connectors** tab is on in every workspace and channel as soon as it is saved. Ben has three ways to keep the GitLab connector narrower:

- Add GitLab from a bundle's page under **What's in it**, so that it applies only to the channels that bundle covers.
- Connect it from one workspace's or one channel's own page, which adds it for that place.
- Restrict it on GitLab's page, so that it is used in only some channels.

To check the result, Ben asks `@Claude what can you access from this channel?` in a developer channel, where the answer should include GitLab.